A Claude API request on the older `server-side-fallback-2026-06-01` beta can't set `fallbacks` to `"default"`. Moving to `server-side-fallback-2026-07-01` solves that, as does passing a list of entries. A string other than `"default"` fails in the same manner, since that word and a list are the only forms server-side fallback takes. The message in both cases, on a 400 `invalid_request_error`, is "fallbacks: Input should be a valid array".